`compact-2026-01-12` is the beta flag for compaction, the Claude API feature that summarizes earlier context server-side in long conversations. In the TypeScript SDK it goes in `betas` on `client.beta.messages.create`, together with a `context_management` edit of type `compact_20260112`. Supported models are Fable / Mythos 5/5.1/5.2, Opus 4.6+ and Sonnet 4.6+.

```typescript
const response = await client.beta.messages.create({
  betas: ["compact-2026-01-12"],
  model: "claude-opus-5-6",
  max_tokens: 16000,
  messages,
  context_management: {
    edits: [{ type: "compact_20260112" }],
  },
});
```